The Bedrock namespace in the Go and Java SDKs holds the resources for Claude Managed Agents on Amazon Bedrock (beta). The C# and PHP SDKs have no such level in the client path.

| SDK | Agents | Sessions | Memory stores |
| --- | --- | --- | --- |
| Go | `client.Beta.Bedrock.Agents` | `client.Beta.Bedrock.Sessions` | `client.Beta.Bedrock.MemoryStores` |
| Java | `client.beta().bedrock().agents()` | `client.beta().bedrock().sessions()` | `client.beta().bedrock().memoryStores()` |
| C# | `client.Beta.Agents` | `client.Beta.Sessions` | `client.Beta.MemoryStores` |
| PHP | `$client->beta->agents` | `$client->beta->sessions` | `$client->beta->memoryStores` |